**Coming from letterboxed detectors: does Claude center images inside its padding?**

*In past projects I removed a border from every side before mapping boxes back.*

Drop that step. Claude pads only the bottom and right edges, so the origin stays at the top-left corner. Scale x and y independently and add no offset.

Do clamp first. Limit each returned coordinate to the resized dimensions so that a point slightly outside the image can't map outside your original. A 1075x1520 upload becomes 924x1307 on a standard-resolution-tier model, which gives this Python:

```python
resized_w, resized_h = 924, 1307
x, y = 930, 653.5
x = min(max(x, 0), resized_w)
y = min(max(y, 0), resized_h)
print((x / resized_w * 1075, y / resized_h * 1520))  # (1075.0, 760.0)
```

Without the clamp, x = 930 would map to about 1082, past the right edge.